Priya runs a hosted MCP server for shipment tracking and keeps a wiki page telling customers which URL and headers to enter by hand. She wants a machine-readable version that a client can read before it connects. An MCP Server Card does this job. Defined in SEP-2127 under the identifier `io.modelcontextprotocol/server-card`, it is a static JSON document that describes a remote MCP server well enough to connect to it before any protocol exchange takes place. Priya serves it with the media type `application/mcp-server-card+json`.

The card has one limit she needs to know: it is advisory. If her card still shows last month's version while the running server reports a newer one, the running server's value counts. Wherever a card and the live connection disagree, the live value wins.